**Q: I've got a pile of messy emails with event details scattered all over them. Do I have to copy each one into Claude by hand to get anything organized out of it?**

No copying is needed. Claude connects to external tools such as your email and reads the information where it lives. It can work through many unstructured documents at once, so forty replies written in forty different styles don't have to be handled one by one. From those messages Claude extracts the specific data you ask for, even when each sender formatted it differently, and turns it into an output you can use right away, such as a spreadsheet. For email, this depends on having the Gmail integration enabled and switched on in your chat.